Ingrid operates several Model Context Protocol (MCP) servers, some on developers' laptops and some in a remote cluster. She keeps a private list of complaints about how connections behave differently across those setups, and she wants to know who in the MCP community works on that layer.

The body she is looking for is the MCP Transports Working Group. It is chartered as a working group, and its mission is to evolve MCP transport bindings, which cover matters such as framing, delivery and connection lifecycle, along with transport-adjacent protocol architecture. The stated aim is that implementations stay interoperable, scalable, reliable and easy to operate across local and remote deployments, which matches both halves of Ingrid's setup. She can find the group's current technical focus in its repository at https://github.com/modelcontextprotocol/transports-wg.